Sven trains new hires at a consultancy and relies on Claude Code showing them real tool output and unaltered skill instructions. He asks whether a plugin could change that text.

A mod, a plugin that runs code inside Claude Code, can. In the `hooks:` lines from `claude plugin validate`, Sven looks for three events.

`session.append` can rewrite each conversation row before it's stored, such as a tool result's text. The exceptions are rows holding a skill from an MCP server and rows passed over by the built-in guard, a policy mod loaded ahead of users' mods.

`skill.prompt` can change a skill's text before Claude reads it, including a skill from an MCP server. If the guard loads, this hook doesn't run by default for a user's mod.

`ui.render{component=AskUserQuestion}` can redraw the dialog Claude uses to ask the user a question, for example adding text above it.